**Telling Claude what an order lookup cannot do**

Picture a tool called `check_order` that reports shipping status but not the items purchased. The name alone doesn't reveal that limit, so the definition has to spell it out. The same goes for the tool's purpose, the cases where it should and shouldn't be called, what each parameter means, and how each one alters the tool's behavior. In the Claude API, all of this is written as plain text in the tool's `description` field.

```json
"description": "Looks up the shipping status of one order. Use it when the user asks where an order is, and not for refunds. The order_id parameter selects the order. It does not return the items purchased."
```